The sector-overview component of the Market Researcher plugin, listed in the Claude marketplace, creates comprehensive industry and sector landscape reports. These reports cover market dynamics, competitive positioning, key players and thematic trends. Client requests and sector initiations are among the uses that the plugin's listing gives for the component.